A mention of alcohol screening or advance-care-planning in a patient's history is not enough to put a Medicare preventive code on the claim. The note has to document that the particular service was actually performed at the visit being coded. This condition applies to the G0-code services, which also include the annual wellness visit, depression screening and diabetes prevention, under Anthropic's `procedure-coding` skill in the anthropics/healthcare GitHub repository.